When the Model Context Protocol (MCP) specification changes, the changelog notes it, and when a project process changes, the MCP community pages reflect it. Those entries come in addition to a fuller write-up that states the context, the options that were considered, the rationale, the next steps, and who made the call. That write-up is the MCP decision record.